**Q: My Agent Skill writes reports, and what I really care about is whether they read well and look polished. I keep trying to turn that into assertions and they all come out mushy. What am I missing?**

Not everything needs an assertion. In Agent Skill evals, assertions (the pass/fail statements graded against each output) should be reserved for things that can be checked objectively, such as "The report includes at least 3 recommendations".

Writing style, visual design, and whether the output "feels right" are hard to decompose into pass/fail checks, which is why your attempts feel mushy. Those qualities are better caught during human review, where a person looks at the actual outputs for each test case alongside the grades. Keep your assertions for the objective requirements and leave the style judgment to that review.